Swap or append? A developer at a dental-lab ordering service has two agent prompts open and wants both agents to ask the stronger model for help more often. One agent is Claude Haiku 4.5 writing order-form code all day. The other is Claude Opus 5, which has been seen skipping useful consults.

Both use the advisor tool (beta, header `advisor-tool-2026-03-01`), where an executor model calls a higher-intelligence advisor model mid-generation. Anthropic offers a call-increasing prompt block for each, and they are applied differently.

- **Haiku coding block:** use it in place of the standard suggested timing and advice blocks. It suits a Haiku executor running predominantly coding or write-task workloads, and not one with substantial lookup or retrieval.
- **Opus checkpoint block:** add it to the system prompt when the Opus executor is under-calling on the workload. Do not add it as a default.